Before his HR team connects Claude to its pay data, an operations director asks a practical question: can this connection only add things, or can it remove them too? The product in question is the Ravio MCP, which links Claude to Ravio's compensation benchmarks and to a company's own pay and salary bands.

It can remove them. The Ravio MCP's tools in the Claude marketplace include four whose names start with `delete_`:

```
delete_band_group
delete_band_location
delete_bands
delete_scenario
```

Three of these name parts of the salary band setup: band groups, band locations and bands. The fourth, `delete_scenario`, has a counterpart in `create_scenario`, so scenarios have both a creation tool and a deletion tool. Modelling band scenarios is one of the uses that Ravio's listing names. The director can also note that the MCP requires an Admin, HR, Market Analyst, or Recruiter role on a paid Ravio plan.